# Comparison: tool confirmations in Managed Agents traces, with and without async tools

In Claude Managed Agents, a tool use can wait for the application to send a `user.tool_confirmation` event. The Claude API's OpenTelemetry tool span is a child of the `anthropic.session.turn` span for the turn in which the tool runs. A turn starts when the session thread enters the `running` state and ends when the thread leaves it. Which turn runs a confirmed tool depends on whether the thread uses async tools.

| Situation | Result in the trace |
| --- | --- |
| No async tools | The confirmation starts a turn, and the tool span's parent is that new turn. |
| Async tools, thread already `running` when it reads the confirmation | No turn span starts. The tool use and its confirmation can share one turn span. |
| Async tools, confirmation moves an idle thread to `running` | A turn span starts, even if other calls still wait on the application. |

With async tools, the script that the agent writes to call its tools gets no span. A confirmation that denies the use produces no tool span from the API.

The turn span's Content attributes help to follow the exchange. Each one is a JSON string. `gen_ai.output.messages` (OpenTelemetry `OutputMessages` schema) lists the agent's messages, tool uses and tool results. `gen_ai.input.messages` (`InputMessages` schema) lists user messages, tool results, `system.message` events and messages from other threads. `gen_ai.system_instructions` (`SystemInstructions` schema) holds the system prompt in effect, but only on a thread's first turn, so a later turn started by a confirmation won't have it. Advisor threads have neither `gen_ai.input.messages` nor `gen_ai.system_instructions`.